**My overnight batch script shouldn't crash if a Claude response happens to contain no text block. What's a defensive way to read the answer in Python?**

Give `next()` a default value. A Messages API response keeps its output in `response.content`, a set of blocks that each have a `type`. This expression looks only at the text blocks:

```python
text = next((b.text for b in response.content if b.type == "text"), "")
print(f"A: {text[:200]}")
```

The generator filters for `b.type == "text"`, and `next()` returns the first match's `text`. With no match, the second argument applies and you get `""` instead of a failure. It returns only the first text block, so loop over `response.content` if you want all of them. Here `response` is the result of `client.messages.create(...)` in the Anthropic Python SDK.